**Project configuration items in the mcp-builder Node guide**

The "Project Configuration" group of the quality checklist in Anthropic's mcp-builder Node/TypeScript guide describes how a Model Context Protocol (MCP) server project should be set up. `package.json` includes all necessary dependencies, the build script produces working JavaScript in the `dist/` directory, and the main entry point is configured as `dist/index.js`. The guide's build command is:

```bash
npm run build
```

It applies to v1 of the TypeScript SDK, `@modelcontextprotocol/sdk`, and only to projects that already depend on that version.